**`POST /files/{fileId}/download` in Google Drive API v3**

`POST /files/{fileId}/download` is a newer download method built as a long-running operation. It returns an `Operation` that the caller polls. The method works both for blobs and for exporting Google Workspace files, and its parameters are `mimeType` and `revisionId`. For synchronous downloads, the google-drive-api skill's reference (google-drive plugin, anthropics/claude-tag-plugins) says to prefer `?alt=media` or `export`.

```
POST /files/{fileId}/download
```